A developer sends Hannah at the internal help desk a screenshot reading `all upstreams failed (2 attempted)`, though the company's Claude apps gateway lists three upstreams, the providers it forwards inference to.

The gateway picks the error by fixed rules. If an upstream returns a status that doesn't trigger failover, the developer gets that response with its status code kept. If every upstream tried fails in a way that does trigger failover, the developer gets the first of these that applies:

1. The last `429`
2. The last `401` or `403`
3. The last `404`
4. The last `501`
5. The gateway's own `502`, `all upstreams failed (N attempted)`

N counts the `upstreams` entries, skipped ones included, minus any whose `groups` list excludes the developer. A count of 2 from three entries tells Hannah that one upstream's `groups` list excludes this developer.